**Q: Which Claude model should I choose if I want the API to discard reasoning between tool calls, so a long loop stays small?**

No model does that. While a tool loop is running, all of its requests belong to one assistant turn, and the thinking from that turn's earlier requests is retained in the context on every model, from Claude Opus 4.6 to Claude Fable 5.2. It is billed as input.

Trimming the blocks yourself is risky. Claude is continuing the same response and needs the reasoning that led to the call. Editing, reordering or dropping some blocks of a run returns a 400 error. Dropping all thinking blocks costs Claude that reasoning, even when no error appears. Models do differ in which earlier thinking blocks they keep, but not for the turn in progress.